**`.sessionId(...)` on `ResourceUpdateParams.builder()`**

`.sessionId(session.id())` tells a resource update which Claude Managed Agents session (beta) it concerns. In the Anthropic Java SDK this ID goes on the `ResourceUpdateParams` builder, whereas the ID of the GitHub repository resource is the first argument of `resources().update(...)`. The token rotation example sets just two values on the builder, the session ID and the new token. It does not repeat the repository's URL or mount path.

```java
client.beta().sessions().resources().update(repoResourceId, ResourceUpdateParams.builder()
    .sessionId(session.id())
    .authorizationToken("ghp_your_new_github_token")
    .build());
```